Roughly 70 extra input tokens for computer use and 60 extra for browser use single out one model. Most supported Claude models see about 4,520 input tokens of overhead from `computer_toolset_20260801` and about 6,610 from `browser_toolset_20260801`, each with default members. The exception is Claude Sonnet 5, where the same declarations add about 4,590 and about 6,670 input tokens respectively. These counts are approximate, and the response `usage` has the exact number for a request.